A ferry operator's finance lead asks why the timetable chatbot got more expensive in the week that it moved to a Claude 5 model. The developer has been guessing from reply lengths, which look unchanged.

Reply length misses the cause, because the Claude API bills thinking, Claude's reasoning before the answer, as output, and Claude 5 and later models think by default. The number to watch is in each response's usage data:

```text
usage.output_tokens_details.thinking_tokens
```

The fix is to lower effort, the setting that is turned down when requests need less reasoning. The developer records `thinking_tokens` for a set of typical timetable questions, lowers effort, runs the same questions again and compares the field before and after. That comparison shows how much thinking the lower setting removed.